**Q: I've worked with prompts for a while and I'm curious about startup. When a chat session begins, does the agent read every one of my Agent Skills in full?**

No. At the start of a chat session the agent goes through a stage called discovery. It scans the default skill directories (in VS Code, `.agents/skills/`) and finds the skills there. From each skill's `SKILL.md` file it reads only two fields, `name` and `description`, which is just enough to know when the skill might be relevant.

For a `roll-dice` skill, the agent learns the name and that the skill applies when someone asks to roll dice. The body of the file, with the terminal commands, is loaded later, when a request matches the description.